Claude Tag, Anthropic's product for adding Claude to Slack, is built to speak only when useful, and Anthropic pursues this through grading. Claude's channel-by-channel choices are graded against a rubric. That rubric is based on principles like how useful the comment is, how confident Claude is in the response, and whether there is a person better suited to respond. Anthropic described the approach on August 13, 2026.